A recipe-import service on Claude Fable 5 makes the model call its save function on every request, trims old turns by rewriting them, and sometimes finishes a conversation on a cheaper model. After a move to Claude Fable 5.1, requests fail.

Claude Fable 5.1 (`claude-fable-5-1`) has three breaking changes from Claude Fable 5 on the Claude API, and the service meets each one. First, forced tool use, meaning `tool_choice` of `any` or `tool`, returns a 400, so the forcing must go. Second, thinking blocks, which hold the model's reasoning, are bound to the producing model. The only other readers are Claude Mythos 5.1, Claude Fable 5.2 and Claude Mythos 5.2, and any other model drops them. Third, editing earlier turns invalidates thinking blocks, a behavior called preserved thinking, so the rewriting step should leave past turns unchanged.